**Why tab reports must be accurate (Anthropic Python SDK)**

The URL that your `confirm` hook sees before approving a browser toolset call is taken from what the driver last reported through `_browser_state`; the SDK does not fetch it from the browser. Accurate approval therefore depends on the driver. It has to act on the tab named by `tab_id` wherever a member takes that field, and flag one tab, truthfully, as `active`. A `new_tab` call adds a stricter condition: if the freshly opened tab is not the sole active tab afterwards, that call fails.